Raw HTTP access to the Claude API means building each request yourself, for example with the command-line tool cURL, and sending it straight to the API endpoint. It fits two situations. The first is a developer who specifically needs direct HTTP calls. The second is a project written in a programming language for which Anthropic publishes no official SDK. In both cases cURL examples show the URL, headers and JSON body of a Claude API request.